Priya supports developers on both Macs and Windows PCs. Before opening Claude Code, she wants one command that shows whether the company's relay answers, streams, and finds the model.

For an LLM gateway, a server that forwards Claude Code requests to a provider, she sends a streaming request from a developer machine. In Bash or Zsh:

```bash
curl -N -X POST "https://llm-gateway.example.com/v1/messages" \
  -H "Authorization: Bearer <developer-key>" \
  -H "anthropic-version: 2023-06-01" \
  -H "content-type: application/json" \
  -d '{"model": "claude-sonnet-4-6", "max_tokens": 16, "stream": true, "messages": [{"role": "user", "content": "count to 3"}]}'
```

In PowerShell, the JSON goes in `$body` and is piped to `curl.exe`:

```powershell
$body = '{"model": "claude-sonnet-4-6", "max_tokens": 16, "stream": true, "messages": [{"role": "user", "content": "count to 3"}]}'
$body | curl.exe -N -X POST "https://llm-gateway.example.com/v1/messages" `
  -H "Authorization: Bearer <developer-key>" `
  -H "anthropic-version: 2023-06-01" `
  -H "content-type: application/json" `
  --data-binary '@-'
```

Priya substitutes her gateway's address and a developer key. The `data:` lines should arrive incrementally, and she repeats the test per model name.